**Claude Opus 4.7 without fast mode**

Claude Opus 4.7 (`claude-opus-4-7`) had fast mode removed on July 24, 2026, while the model itself remained available at standard speed. From that date, adding this option to a Claude Opus 4.7 request produced an error:

```
speed: "fast"
```

Claude Opus 4.6 differs here, because it falls back to standard speed. Developers who wanted to keep fast mode were pointed to Claude Opus 5 or Claude Opus 4.8.